`scripts/sequence_profile.py` is a script in the `binder-gauntlet` skill from the anthropics/life-sciences repository. It reproduces every sequence-based descriptor column of the developability reference panel in the skill's back-tests page. The structure columns need more than the script: a solvent-accessibility library and a model of the complex. The skill is installed in Claude Code with two commands:

```
/plugin marketplace add anthropics/life-sciences
/plugin install binder-gauntlet@life-sciences
```